A nonprofit that runs a bird-identification app asks a volunteer to automate hooking its Google Cloud bucket up to Claude. She wants to know what credential to request, and whose account it should come from.

The job is customer-owned storage, part of Enterprise Frontier Safeguards (EFS, in beta), which keeps a workspace's Sealed Safety Data in a bucket in your own cloud account. Scripted setup goes through the Admin API, and every request needs an access token that passes two checks. The token carries the `org:admin` scope, and the account it belongs to has the admin role. The volunteer therefore needs a token issued for an admin's account.

She should also plan for expiry. The token is short-lived, so a 401 error on any request means it is time to get a new one and send the request again.